A streaming client that handles Claude refusals with fallback credit (beta) has three behaviors to allow for. A refused retry can return a fresh token of its own. Some cloud platforms can deliver a token with no `fallback_has_prefill_claim` beside it. And both `fallback_has_prefill_claim` and `fallback_credit_token`, the value redeemed by a retry on another model, arrive at the close of the stream, in the final `message_delta` event.